**Get Review Item (Anthropic beta Compliance API)**

Get Review Item is an endpoint of Anthropic's beta Compliance API, called with the GET method and an item ID in the path:

```
GET /v1/compliance/review/items/{item_id}
```

It returns a message that Anthropic flagged for your organization to review, and the result includes both the request and the response of that message. One condition applies to the call: when the message was recorded with a user profile, the caller sends that profile's ID in the `anthropic-user-profile-id` header.